Diego builds storefronts for small shops. He wants Claude to be able to run his project's package manager and version control commands from a GitHub workflow without being stopped or asking first.

Claude Code Action, the GitHub action that runs Claude on pull requests and issues, lets him allow individual Bash commands by passing `--allowedTools` through the `claude_args` input:

```yaml
claude_args: |
  --allowedTools "Bash(npm:*),Bash(git:*)"  # Allows npm and git commands without asking
```

The rule `Bash(npm:*)` covers npm commands and `Bash(git:*)` covers git commands, separated by a comma in one quoted list. Such rules matter because in auto mode, the default, a safety review decides any Bash command that no allow rule covers and can block it. With `--permission-mode acceptEdits` or `default`, most Bash commands are denied unless allowed. Allowing git does not enable rebasing, which Claude's system prompt in the action still has it decline.